Creating an agent memory store and editing its name, description, or metadata are logged as separate events in the Claude Compliance API activity feed, and each event names the store in `memory_store_id`. A new store appears in `GET /v1/compliance/activities` under the type `platform_memory_store_created`. A change to an existing store's name, description, or metadata appears under `platform_memory_store_updated`. Edits to the content or path of an individual memory document use a different type, `platform_memory_updated`.